# Version history in Claude Managed Agents: a PHP textbook passage

Every agent in Claude Managed Agents carries a version. The agent object, which holds the model, system prompt and tools, cannot be altered within a given version. When an update changes something, the platform records a further version rather than rewriting the existing one.

In the PHP SDK the update method lives under the beta namespace. Its first argument is positional and identifies the agent. The named argument `version:` follows, carrying the agent's version, and the remaining named arguments supply the fields to change. Here the system prompt gains an instruction about tests:

```php
$updatedAgent = $client->beta->agents->update(
    $agent->id,
    version: $agent->version,
    system: 'You are a helpful coding agent. Always write tests.',
);
echo "New version: {$updatedAgent->version}\n";
```

Two version values appear in that snippet. `$agent->version` goes into the call, and `$updatedAgent->version` comes out of it as the newly created version.

The accumulated history can be read back with `$client->beta->agents->versions->list()`, which takes the agent ID. Calling `->pagingEachItem()` on the result yields the entries one at a time for a `foreach` loop, and each entry offers `version` and `updatedAt`:

```php
foreach ($client->beta->agents->versions->list($agent->id)->pagingEachItem() as $version) {
    echo "Version {$version->version}: {$version->updatedAt->format(DateTimeInterface::ATOM)}\n";
}
```

The `format()` call is there because the SDK returns `updatedAt` as a date-time object, and `DateTimeInterface::ATOM` is one format for printing it. The `archivedAt` property on an archived agent is the same kind of object and is printed the same way.